The icd10-cm-skill in Anthropic's Claude for Healthcare plugin says that a claim reflects the encounter, not the patient's chart. Citing the ICD-10-CM Official Guidelines for outpatient coding, it puts codes in this order:

1. The reason for the visit, known as the first-listed diagnosis.
2. Conditions evaluated, managed or treated at this visit. A medication refill or "stable, continue current plan" counts as managed.
3. Chronic comorbidities, but only if they were addressed or changed medical decision-making at this visit.